A survey-analysis company has one shared helper for walking Claude API lists. It looks for a `next_page` cursor in each response and passes it as `page`. Pointed at the list of bulk jobs in the Message Batches API, the helper finds no such field and quits after the first page.

That endpoint uses another cursor scheme, as do the Models API and several Admin API endpoints. They accept `after_id` and `before_id` query parameters in place of `page`. Their responses contain `has_more`, `first_id`, and `last_id` in place of `next_page`.

The helper needs a second code path that reads those three response fields and sends `after_id` or `before_id`, and it should choose the path by endpoint. A call such as `GET /v1/models` takes the new path. Each endpoint's reference page gives its exact pagination fields.